# Reference: Default Connectors in Claude for Legal, by Plugin

Claude for Legal, in Anthropic's GitHub repository anthropics/claude-for-legal, has 12 plugins. Each one has a default `.mcp.json` file that lists the MCP (Model Context Protocol) connectors it ships with, meaning the servers through which Claude reaches outside systems. Two connectors are in the default file of all 12 plugins: Slack and Google Drive (`gdrive`). The table shows the further defaults that CONNECTORS.md lists, arranged by plugin.

| Plugin | Default connectors besides Slack and Google Drive |
|---|---|
| commercial-legal | Definely, iManage, TopCounsel, Ironclad, DocuSign / DocuSign CLM |
| corporate-legal | Definely, iManage, Solve Intelligence, TopCounsel, Box |
| litigation-legal | CourtListener, TopCounsel, Everlaw, Trellis, Aurora |
| ip-legal | CourtListener, Descrybe, Solve Intelligence |
| legal-clinic | CourtListener, Descrybe, Courtroom5 |
| law-student | CourtListener, Descrybe |
| product-legal | Linear, Atlassian (Jira), Asana |
| legal-builder-hub | Lawve AI |

After the two universal connectors, CourtListener has the widest reach, with four plugins. Descrybe and TopCounsel each ship with three. Definely, iManage and Solve Intelligence each ship with two, and corporate-legal is one of the two in every case.

The remaining connectors belong to one plugin each. Box is a default only in corporate-legal, Courtroom5 only in legal-clinic and Lawve AI only in legal-builder-hub. Ironclad and DocuSign / DocuSign CLM are limited to commercial-legal. Everlaw, Trellis and Aurora are limited to litigation-legal, while Linear, Atlassian (Jira) and Asana appear only with product-legal.

For the authoritative list, CONNECTORS.md points to the `.mcp.json` in each plugin directory.